Instruction files enter Claude Code's context at more than one time: at the start of a session, and during the session when they are loaded lazily. To run a hook (an automatically triggered, user-defined handler) whenever a `.claude/rules/*.md` file or a CLAUDE.md file comes into context in either case, register it on the event called `InstructionsLoaded`.